**The closing record of a Feature Development Plugin run**

To leave a record of finished work, the guided feature workflow ends with a written recap. That recap lists what was built, which key decisions were made, which files were modified, and what steps are suggested next. Every todo is also marked complete at this point. In Anthropic's Feature Development Plugin, started with the `/feature-dev` command, this documenting step follows the quality review and is called Phase 7 (Summary).